**Describing both the typical task and the slow task**

Some tasks run by a Claude-powered agent finish at an ordinary pace and others drag, so the Claude Cookbook records two numbers in its latency optimization notebook. For the typical experience, it takes the duration that half of the tasks come in under. For the slow experience, it takes the duration that covers nine tasks out of ten. The first figure is the median, written p50, and the second is the 90th percentile, written p90.